**We have a heavily used project with around 6,000 sessions. I figured the Compliance API would just chew through it over several calls. Why the 409?**

The session count may be the reason. Delete project can refuse a claude.ai project in the new projects experience that has more than 5,000 sessions, responding with 409 Conflict and deleting nothing. You're right that a project with many sessions can take several calls, but that concerns partial progress followed by a 429 or a 503 with no error code. This 409 involves no progress.

The same status also appears when a session blocks the delete, such as the session of a thread connected to the owner's computer. Delete project is available only to Claude Enterprise organizations.